A program manager cleaning up old work in Linear worries about removing something the team may want back in six months. How long a record stays recoverable depends on which mutation she uses. Linear uses soft deletes, as the `linear-api` skill reference in Anthropic's claude-tag-plugins repository explains. Mutations named `*Delete` move a record to the trash, where it is recoverable for 30 days. Mutations named `*Archive` archive it, and an archived record is recoverable indefinitely. Six months is past the trash window, so archiving suits what she may need later. To see archived records, she sets `includeArchived: true` on a connection, which is Linear's term for a list field:

```graphql
issues(first: 50, includeArchived: true) { nodes { id } }
```